People working in cybersecurity, operations, design and data science are among the non-traditional developers expected to gain access to agentic coding through new form factors and interfaces. Anthropic makes this prediction, which it calls coding democratizing beyond engineering, in its 2026 Agentic Coding Trends Report. As evidence that the shift is already underway, it points to a tool built to let non-developers automate file and task management: Cowork.